Keeping Claude artifacts internal to a Team or Enterprise organization requires closing two routes, public links and email invitations to outsiders. Closing only one is not enough, because each has its own switch. An Owner leaves External sharing off for the links and Email invitations outside your organization off for the invitations. Even then, link sharing remains possible for an artifact that was given individual permission through "Allow external sharing."